**Q: Our organization has domain restrictions in the Claude Console, and my Managed Agents web tools have their own domain filters. Which one wins? And what happens on redirects?**

Neither overrides the other, since both lists apply together. The tool's own list is the `allowed_domains` or `blocked_domains` setting on its `configs` entry in `agent_toolset_20260401`. With organization restrictions set, `web_search` returns only results that the organization's list and the tool's list both allow. `web_fetch` returns an error result for a URL that either list excludes.

Redirects are covered: if the requested URL passes both lists but a redirect leads to a URL that either list excludes, `web_fetch` returns an error result. Listing a host in the tool's `allowed_domains` therefore can't unlock a host that the organization excludes.